A ski-resort concierge bot on Claude Sonnet 5.5 looks up lift status and snow depth through tools, and its developer wants replies with no deliberation up front. Sending `thinking: {type: "disabled"}` to the Claude API gives a 400.

Claude Sonnet 5.5 has its own thinking-off mode:

```json
{
  "model": "claude-sonnet-5-5",
  "thinking": {"type": "between_tools"},
  "output_config": {"effort": "high"}
}
```

With `between_tools`, Claude Sonnet 5.5 does not think before responding. The short updates it writes between tool calls come back as thinking blocks, which the bot's parser should expect. The mode needs effort `high` or below, since `xhigh` and `max` return a 400. Placing `display`, `budget_tokens` or `block_binding` beside it is also a 400. Any other model answers with 400 `"thinking.type.between_tools" is not supported for this model.`